**Worked example: moving an internal tool from Anthropic C# SDK 13.17.0 to 13.20.0**

A platform team's tool manages user profiles, administers the organization, configures Claude Managed Agents and reports costs. The team walks through each release it crosses.

**13.18.0 (2026-12-07), profiles.** The beta user profiles resource kept its enrollment URL method but stopped sending a beta value by default. Its fields became the generally available set plus `policy_attestations`. The team gained `programs`, `enforcement_status`, `enforcement_actions`, an enforcement status filter for listing, and eligibility list methods (list, retrieve, download) with typed errors.

**13.19.0 (2026-12-09), administration.** Connectors, Connector Requests and Connector Request Blocks reached the Admin API. The tool could now read and replace the IP allowlist and call endpoints for Claude Tag Bundle repositories and plugins.

**13.19.0, tools.** Async tools arrived as `status` on tool results, the `wait_20261101` tool and `capabilities.async_tools`. For Managed Agents, the release placed `async_tools` on sessions and deployments and `permission_policy` on custom tools.

**13.19.0, error handling.** The team extends its handler with `baa_confirmation_required` for workspace create and update, `compliance_api_in_use` for compliance settings updates and `inference_geo_required` for messages. It also covers `linked_billing_required`, `media_download_failed`, `media_processing_failed` and the codes for JSON value and document text limits.

**13.20.0 (2026-12-10), reporting.** Usage and cost reports gained filtering and grouping by claude.ai Project and by Project tag, and the Admin API began supporting Project tags. The monthly cost page can now group spending by Project tag or filter down to a single Project.